**Q: Fact-checking Claude's long answers takes me ages because I have to hunt down where everything came from. Any way to speed that up?**

Use source grounding, which means asking Claude to cite the source behind each claim in its response. With the citations in front of you, you can quickly see which statements hold up and which need more research on your part. The checking remains your job; the citations make verifying against an external source easier. That kind of external verification was the most commonly reported practice in Anthropic's 2026 interviews with Claude Academy participants, where 51% described checking Claude's output against something outside the conversation, such as source documents, official docs, their own data, another person or another AI.